Up to about 35 percent more tokens can come from identical text after a move from an earlier Claude model to a newer one. The models that can show this increase are Claude Opus 4.7 and later. For an app that enforces an input token limit on Claude API requests, a PDF that passed on an earlier model might exceed the limit after the move, so it has to be counted again by calling `client.messages.count_tokens()` with the new model.